**Q: Once a conversation summary exists, does the Claude Cookbook's instant compaction code resend the whole chat to refresh it? Is that call cached?**

By default it does neither. In the Python class `InstantCompactingChatSession` (Anthropic SDK, `claude-sonnet-4-6`), `_update_session_memory` sends only the messages added since the last summary. One more user message follows them, containing the compaction instructions (`SESSION_MEMORY_PROMPT`), the existing summary (the session memory) and a request for a complete updated version:

```python
compaction_update_messages = [
    {
        "role": "user",
        "content": SESSION_MEMORY_PROMPT
        + f"""There is an existing session memory: {self.session_memory}. Return the entire session memory with updates to reflect new messages.""",
    }
]
response = client.messages.create(
    model=MODEL,
    max_tokens=5000,
    system=self.system_message,
    messages=new_messages + compaction_update_messages,
)
```

This request does not use prompt caching. To cache it, replace `new_messages` with `add_cache_control(self.messages)`, the recipe's helper that marks the last user message with `cache_control`.